**Keeping a deployment on the newest agent version in Terraform**

A Claude Managed Agents deployment does not advance by itself when its agent is updated, if the Terraform configuration gives only the agent's `id`. To make it advance in the same apply that changes the agent, pass the agent resource's `version` attribute alongside the `id`. In the Anthropic Terraform provider, both values go in the nested `agent` object of the `anthropic_beta_deployment` resource.

```hcl
# stays on its version
agent = { agent = { id = anthropic_beta_agent.reporter.id } }

# alternative: moves with the agent
agent = { agent = { id = anthropic_beta_agent.reporter.id, version = anthropic_beta_agent.reporter.version } }
```